"Why should I trim it? It's my file," asks a developer whose museum audio-guide tool gives Claude six pages of rules for writing exhibit captions. She assumes the rules sit in a space of their own and cost the rest of the conversation nothing.

They do not. Packaged as an Agent Skill on Claude Platform, with the instructions in a `SKILL.md` file, the caption rules go into the same context window as everything else Claude needs. The system prompt is in there. So are the conversation history, the metadata of other Skills, and the request a curator has just typed. Anthropic calls the context window a public good for this reason, and it is why Skill content should be concise. She should shorten the caption rules, since the space they occupy is shared with the curator's conversation.